**Rockhopper MCP's Tools Compared by Purpose**

Rockhopper MCP, which connects an AI assistant to the spreadsheets, presentations and documents enrolled in a Rockhopper workspace, lists 24 tools. They can be sorted into five groups.

| Purpose | Count | Tools |
|---|---|---|
| Linking accounts | 6 | `connect_microsoft`, `microsoft_link_status`, `disconnect_microsoft`, `connect_google`, `google_link_status`, `disconnect_google` |
| Finding and enrolling files | 5 | `list_files`, `search_files`, `search_drive_files`, `list_unenrolled_files`, `enroll_file` |
| Versions and change history | 5 | `create_version`, `get_file_versions`, `get_cell_history`, `get_unattributed_changes`, `discard_changes` |
| Reviews | 4 | `create_review_request`, `approve_review`, `cancel_review`, `get_reviews` |
| Comments | 4 | `add_comment`, `get_file_comments`, `reply_to_comment`, `resolve_comment` |

The account-linking group is the largest because Microsoft and Google each have a parallel set of three tools, one to connect, one for link status and one to disconnect.

Reviews and comments each have four tools, but they serve different tasks. The review tools support approvals: a user can request a review on a specific version of a file, approve it or cancel it, all without leaving the current workflow. The comment tools support discussion: a user can read the threads on a file, reply to them and resolve them in one place, which Rockhopper presents as an alternative to hunting through email and chat.

The two five-tool groups also divide the work. One deals with locating files and enrolling them in the workspace, and the other deals with the versions and changes of a file.